Half the projects in a translation agency's job queue are rejected with `invalid_request_error` when the queue hands them to an agent. The addresses were gathered from developers' git settings, so some are SSH addresses and others end in `.git`.

Claude Managed Agents (beta, header `managed-agents-2026-04-01`) accepts one shape for the `url` of a `github_repository` resource, the entry that mounts a repository into a session's sandbox. It must be the HTTPS URL, written `https://github.com/<owner>/<repo>`, with no `.git` suffix. SSH URLs and any other form are rejected with that error.

The queue should build each address from owner and name, as in this Python snippet:

```python
resource = {
    "type": "github_repository",
    "url": f"https://github.com/{owner}/{repo}",
}
```

The `repo` value has to be the bare repository name, so the agency strips `.git` from the stored entries first.